The usual way to provide Enterprise Frontier Safeguards (EFS) to your own customers is through an external organization kept apart from the internal one. In one case the unit of separation is an account instead. You set up a separate account for serving those end customers, and it can hold promptable and non-promptable offerings together, so a second one isn't required. This is the arrangement for Claude on Amazon Bedrock.